A crossword-clue generator ships as a container image, and its maintainer likes to control everything through the deployment file. She wonders which of the tracing settings for Claude calls she can change there without rebuilding.

The Anthropic SDK's OpenTelemetry options decide what goes into spans (trace records) and where they are sent. Each can be set in code, and four also have an environment variable:

- Content mode: `ANTHROPIC_OPEN_TELEMETRY_TRACES_CONTENT_MODE=content` includes prompts and responses.
- Content limit per span: `ANTHROPIC_OPEN_TELEMETRY_TRACES_MAX_CONTENT_BYTES`.
- Propagation: `ANTHROPIC_OPEN_TELEMETRY_PROPAGATION=false` stops trace context and baggage headers, in every SDK except C#.
- On/off switch: `ANTHROPIC_OPEN_TELEMETRY=false`.

Two options have no listed variable, so she sets them in code: `conversation_id`, which links calls together, and `tracer_provider`, which picks the provider that receives spans. One caution applies: passing `open_telemetry` to the client overrides that option's environment variables as a whole.